**Reference: which Inspector tab answers which question about a Claude Managed Agents session**

The Inspector is a side panel in the Console session viewer, the no-code debugging tool found under Managed Agents -> Sessions in the Console sidebar and limited to Developers and Admins. The `d` key shows and hides the panel, which has five tabs.

**How much has the session spent? Session tab.** It holds the session's details and metadata, along with a chart that plots cumulative cost against the budget.

**What exactly did the server record? Events tab.** Raw events are listed in server order, each with its JSON. A Deltas view covers messages that streamed while the page was open.

**Is a tool slow or failing? Tools tab.** Every configured tool appears with its call count, failures, and median duration. From there you can jump to any individual call.

**What did the agent have to work with, and what did it produce? Resources tab.** This tab shows mounted files, repos, and memory stores, including the memory changes made in this session. It also lists files in `/mnt/session/outputs` and skills under `/workspace/skills`.

**How is each thread doing? Threads tab.** Status, context size, and cost are given per thread. A chart tracks context size for the current thread, and the tab is also where you switch from one thread to another.

Cost therefore appears in two tabs at different scales: Session charts the running total against the budget, while Threads breaks cost out thread by thread.